Finding the right migration guide for a Claude API version is a two-step lookup: first the index of versions, then the guide itself. Guides exist per version, so the correct URL depends on which version is involved. The links are gathered at `https://platform.claude.com/docs/en/api/versioning.md`, the Claude API's page titled API versions.